`user_profile` is the `bill_to` value in `billing_policy` that changes the outcome when a Linked billing request (Claude Platform OAuth, beta) is sent with an API key instead of the customer's OAuth access token. Combined with the `anthropic-user-profile-id` header, it makes that request fail or bill the customer named in the header. Without it, Anthropic bills you, the app's developer, whether the request has the header alone or neither. The full guard also includes the `user-profiles-billing-2026-10-01` beta header.